Rohan runs cloud infrastructure for a retailer. One team using the Claude for Office add-in needs to go through a different gateway that speaks Google's Vertex format, while everyone else keeps the defaults.

The bootstrap endpoint, the admin-hosted service that returns per-user JSON, can set any cloud config key from the add-in manifest: `gateway_url`, `gateway_token`, `aws_role_arn`, `gcp_region` and the others. Names and meanings are the same as in the manifest, applied per user.

Vertex has one extra requirement, noted in the `claude-for-msft-365-install` bootstrap command. Returning `gateway_api_format: "vertex"` also needs `gcp_project_id` and `gcp_region`, either in the same response or at a lower layer such as the manifest or extension attributes. The add-in uses both as path segments in the Vertex `:rawPredict` URL that it constructs. A value of `"bedrock"` needs no extras. Rohan returns all three keys for that team.